# Three Ways to Authenticate the Claude Code Base Action, Compared

A step that begins `uses: anthropics/claude-code-base-action@beta` runs Claude Code on the task in its `prompt` input, or in the file named by `prompt_file`, and it needs a credential. Three options shown in the Claude Code Base Action README's usage examples are compared below.

| Method | Inputs | Kind of credential | Job permission noted |
| --- | --- | --- | --- |
| API key | `anthropic_api_key` | Static | None stated |
| OAuth token | `claude_code_oauth_token` | Static | None stated |
| Workload Identity Federation | `anthropic_federation_rule_id`, `anthropic_organization_id`, `anthropic_service_account_id` | Short-lived access token | `id-token: write` |

Each static option takes a single line that reads a secret. The OAuth token is used instead of an API key:

```yaml
anthropic_api_key: ${{ secrets.ANTHROPIC_API_KEY }}
```

```yaml
claude_code_oauth_token: ${{ secrets.CLAUDE_CODE_OAUTH_TOKEN }}
```

Workload Identity Federation replaces a static API key or OAuth token with an exchange. The action fetches the workflow's GitHub OIDC (OpenID Connect) token, and the Claude Code CLI trades it for a short-lived access token. In the README's example, the rule ID starts with `fdrl_`, the organization ID is a UUID and the service account ID starts with `svac_`:

```yaml
permissions:
  contents: read
  id-token: write

steps:
  - name: Run Claude Code with workload identity federation
    uses: anthropics/claude-code-base-action@beta
    with:
      prompt: "Your prompt here"
      anthropic_federation_rule_id: fdrl_xxxxxxxxxxxx
      anthropic_organization_id: 00000000-0000-0000-0000-000000000000
      anthropic_service_account_id: svac_xxxxxxxxxxxx
```

Federation must not be combined with either static method. If `anthropic_api_key` or `claude_code_oauth_token` is set alongside the federation inputs, the static credential takes precedence and federation will not be used.